Ravi, who runs a litigation boutique, wants to spend the afternoon on firm-wide questions and would like no particular client's case selected while he does.

The litigation-legal plugin from Anthropic's claude-for-legal GitHub repository has a subcommand for this: `/litigation-legal:matter-workspace none`. The plugin keeps track of which matter is in use through one line in the practice-level CLAUDE.md, the file holding the practice profile. The `matter-workspace` skill tells Claude to set that `Active matter:` line to this value:

```
none — practice-level context only
```

The skill also instructs Claude to confirm the change with the user. Ravi is then detached from any active matter and works at practice level only. When he returns to a case, `/litigation-legal:matter-workspace switch <slug>`, with the matter's short name, selects it again.